Marco runs a small bakery and asks an AI chatbot whether flour prices went up this morning and how the new oven model feels to work with. He assumes it checks the internet as he types and has some hands-on sense of equipment.

Both assumptions are wrong by default. According to the Knowledge lesson in Claude Academy's AI Capabilities and Limitations course, an AI model has no real-time browsing by default and no lived experience. It knows what it was exposed to during training, and only that.

For this morning's prices, Marco needs a feature that reaches outside the training data, such as web search, or he can paste in his supplier's price list. For how the oven handles, the model can draw only on whatever was written in its training data, since it has never operated one.